The UI State and Components Specification is a design document for the email-agent demo in Anthropic's anthropics/claude-agent-sdk-demos repository. It defines a system for managing persistent UI state and for rendering custom components inside the email agent. Its central move is to split state management, meaning the data, from rendering, meaning the presentation. Actions and listeners are responsible for updating state, and components are responsible for visualizing that state.